**I posted "same chart but for last quarter" as a new message in the channel and expected Claude Tag to pick up from yesterday's thread. Isn't a channel all one conversation?**

It isn't. For Claude Tag, the continuing conversation is the thread. A new message in the channel, outside an existing thread, begins a fresh conversation, so it should carry whatever Claude needs to do the job, such as the metric and the time period. Either rewrite your message to ask for, say, signups for last quarter by name, or go back to yesterday's thread and post your short follow-up as a reply there.